**Decision guide: is "A complete guide to building skills for Claude" meant for you?**

Skills let you teach Claude your workflows once and have Claude apply them consistently. Anthropic's "A complete guide to building skills for Claude," dated January 29, 2026, explains how to make them. Three questions show how it fits your situation.

**1. Which reader are you?** Anthropic names four intended audiences.

- You are a developer and want Claude to follow specific workflows consistently.
- You build MCP connectors and want to add workflow knowledge to your integrations.
- You are a power user automating repeatable tasks.
- You are part of a team that wants to standardize how Claude works across your organization.

Matching any one of these descriptions puts you in the guide's audience.

**2. Does your skill involve an MCP integration?** Either answer leaves the guide relevant. If no integration is involved, you are building a standalone skill, meaning one that works with Claude's built-in capabilities, and the guidance applies. If you are enhancing an MCP integration, the guidance also applies, and there is a dedicated section on MCP + Skills for readers who want it.

**3. Do you know what you want to automate?** Anthropic's time estimate depends on this. For someone who already knows the top 2-3 workflows they want to automate, Anthropic says to expect about 15-30 minutes to build and test a first working skill using the skill-creator. The estimate covers both building and testing, it refers to a first skill, and it assumes that the skill-creator is the tool used.